**Trade-offs of chained verification in Claude Code**

Chaining verification skills, so that one skill calls another at its end, trades flexibility for automation. Delba de Oliveira's July 22, 2026 article says it can be skipped when the steps are independent enough that you sometimes want to run one without the others. She also warns that chained verification loops can increase token spend, which is why it is best to test them before deploying them broadly.